**Zoom Video SDK: same feature names in Unity as in native?**

Not necessarily. The Unity versioning and compatibility reference in the `video-sdk` skill of the partner-built Zoom plugin (anthropics/knowledge-work-plugins repository) warns that "Some docs and feature names may differ between wrapper and native platform references." The wrapper here is the Zoom Video SDK's Unity package, release `0.0.2-beta`, and the native platform references are those for SDKs such as Android, iOS and macOS. A name taken from native documentation may not be the name used in Unity. The plugin's reference lists this as drift to watch, and it advises validating each API or event in the wrapper's reference docs before implementation.